**A tutorial I bookmarked forces JSON by adding a final assistant message. Still a good idea in C# with `claude-opus-5-6`?**

Not with that model. The technique is called prefill: the input ends with an assistant turn, which in the Anthropic C# SDK is a trailing `AssistantMessageParam`.

```csharp
Messages = [
    new UserMessageParam { Content = "List three cities as JSON" },
    new AssistantMessageParam { Content = "[" }, // prefill: 400 on claude-opus-5-6
],
```

Prefill is not supported on Fable 5/5.1/5.2, Mythos 5/5.1/5.2, Opus 4.6+, Sonnet 4.6+ and Claude Haiku 5.5, and such requests return a 400. `claude-opus-5-6` falls under Opus 4.6+. Remove the trailing assistant message and use structured outputs, set through `OutputConfig.Format`, to control the shape of the response.